# Questions about surprising `resolveSettings()` results in the TypeScript Agent SDK

`resolveSettings()` is an alpha function in `@anthropic-ai/claude-agent-sdk` that returns a snapshot of the merged Claude Code settings for a directory.

**Why does the snapshot show `bypassPermissions` when my session doesn't use it?**
`permissions.defaultMode` is returned unaltered from every tier. When project or local settings contain `'auto'` or `'bypassPermissions'`, the snapshot can include that value, while a live session ignores it.

**Why are the project settings from a different folder than I expected?**
Project and local settings are resolved relative to `options.cwd`, and its default is `process.cwd()`. Set it explicitly when your process runs somewhere else. Like every field of the function's single options object, it is optional.

```typescript
const { effective } = await resolveSettings({ cwd: "/path/to/project" });
```

**I passed `managedSettings`. Why does the snapshot contain settings that are missing from the live session?**
`options.managedSettings` carries the policy-tier settings that an embedding host supplies, under the same rules as `managedSettings` in `Options`. The one difference is that `resolveSettings()` doesn't execute a configured `policyHelper`, the subprocess an administrator can set up. The snapshot can therefore keep settings that a live session drops.

**Why does `reg.exe` start on Windows even though I set `readRegistryPolicy`?**
Confirm that you run Agent SDK v0.3.345 or later, which the option requires. Then check what your function does. On native Windows it must be synchronous and have the type `() => { hklm: string | null; hkcu: string | null } | undefined`, returning the string in each hive's policy registry value named `Settings`. A return value of `undefined` or a thrown error makes the SDK start `reg.exe`. For a hive with no value, put `null` in that field.